**Exporting Claude Code session, tool, and token data**

An administrator who wants data on Claude Code sessions, tool use, and token consumption can get it as an OpenTelemetry export. The choice of API provider doesn't limit this option: it works on Amazon Bedrock, Google Cloud's Agent Platform, and Microsoft Foundry as well as on Claude Console and Claude for Teams or Enterprise. Claude Code calls this capability usage monitoring.